**Running a report is just another read, right? So Claude can kick one off without checking with me?**

Not under the Claude for Financial Advisors plugin from Anthropic. For portfolio systems that look up values and run reports but return no structured holdings, the file `partials/rules/report-only-systems.md` says that running a report "is a job in the system rather than a read." Claude is therefore instructed to do three things: confirm with the advisor before starting the run, say roughly what the report will contain, and describe what is happening while the report runs instead of waiting in silence. Plain lookups, such as finding an account or reading a report's parameters, go ahead without confirmation.